**The `format` keyword in `--json-schema`**

Claude Code's `--json-schema` flag, which sets the shape of structured output from `claude -p --output-format json`, accepts schemas containing the JSON Schema `format` keyword. An example is `"format": "email"`. Claude Code treats the keyword as an annotation and does not enforce it, so the schema below is accepted without the `email` format being checked.

```json
{"type":"object","properties":{"contact":{"type":"string","format":"email"}}}
```